**Q: I keep burning through my Claude Code limits and suspect one of my MCP servers or plugins. How do I find out what's eating them?**

Run `/usage`. Claude Code 2.1.149 (May 22, 2026) gave that command a per-category breakdown of what drives your limits usage. The categories were:

- skills
- subagents
- plugins
- per-MCP-server cost

Because MCP cost is shown for each server, you can compare servers individually. A follow-up in Claude Code 2.1.152 (May 27, 2026) extended the `/usage` breakdown to include large session files, scanning them with a streaming read so that memory usage stays flat.